**Q: Is Claude's permission to use my saved logins one global switch? And if I pick the stricter setting, is everything hidden from Anthropic?**

No on both counts. In Claude's saved logins (beta, rolling out gradually on Pro, Max, and Ultra plans in the US), every login carries its own permission mode. The default is "Ask every time," where you approve each sign-in with your passkey. The alternative is "Always allow," where Claude can sign in without asking. You can change a login's mode later.

Two things hold in either mode. Anthropic can see the site and your username. And once Claude has signed in to a site, it can stay signed in without asking you again.